**Q: Succeeded result from a Claude Message Batch, Python SDK. I expected a plain string but got nested objects. How do I pull out the text?**

The reply is a message whose `content` is a list of content blocks, each with a `type`. Get the message from `result.result.message`, then pick the first block of type `text`:

```python
for result in client.messages.batches.results(batch.id):
    if result.result.type == "succeeded":
        msg = result.result.message
        text = next((b.text for b in msg.content if b.type == "text"), "")
        print(result.custom_id, text)
```

The generator expression filters blocks by type, and `next()` takes the first match regardless of its position in the list. The second argument, `""`, is the fallback: if the message contains no text block, you get an empty string. Note the doubled name `result.result`, where the outer object also carries `custom_id`.